SDK features come first among the recommended practices for handling errors in Claude Messages API streams. The SDKs include message accumulation and error handling, and applications should rely on both. As one example of the SDK assembling a streamed response, the Python SDK can stream internally and hand back the complete `Message` object, identical to what `client.messages.create()` returns:

```python
client = anthropic.Anthropic()

with client.messages.stream(
    max_tokens=128000,
    messages=[{"role": "user", "content": "Write a detailed analysis..."}],
    model="claude-opus-5-6",
) as stream:
    message = stream.get_final_message()
```